A platform engineer at a large company has built an agent that sorts nondisclosure agreements, and his small team does not want to operate the machinery that keeps it running. Claude Managed Agents lets a team take any agent it builds on the Claude Platform, Anthropic's API, and have Anthropic run it as a hosted service. Long-running sessions, scoped permissions and the audit trail are handled for the team. Anthropic's legal industry guide names platform and legal engineering teams as the primary users and offers a close example: a Contract Review agent that might handle NDA triage across thousands of incoming agreements. The guide phrases the task as "Deploy our NDA triage agent as a managed service with scoped permissions and audit tracing."